A bedtime-story app does two things with Claude: it measures how long a prompt is, then asks for the story. The team is about to try a beta feature and wonders whether the app's AWS role must be widened first.

It does not. Claude Platform on AWS authorizes routes through IAM actions in the `aws-external-anthropic` namespace, and this app's two routes map to two of them:

```text
POST /v1/messages                CreateInference
POST /v1/messages/count_tokens   CountTokens
```

`CreateInference` permits sending messages, and `CountTokens` permits the token count. They are distinct actions, so the policy names both. Each action also authorizes requests that carry the `anthropic-beta` header, because beta variants of a route have no separate IAM action. The story app can add that header to its Messages calls while keeping the same two grants.